Public client and confidential client are two terms that the `zoom-oauth` skill of the Zoom plugin for Claude uses to classify apps. A public client cannot keep secrets; mobile apps and SPAs are the examples, and the skill says such clients should use PKCE (Proof Key for Code Exchange). A confidential client can keep secrets, and backend servers are the example given for it.